**Field monitor template: which model, and where is effort set?**

I expected `model:` followed by a single string. What does the template really use?

**Answer:** The Field monitor template for Claude Managed Agents, an agent that writes a weekly brief on a technical topic, sets its model as an object. In the YAML frontmatter of `agent.md`, the agent definition file, two keys are nested under `model:`:

```yaml
model:
  id: claude-opus-5-6
  effort: low
```

The `id` key names the model, `claude-opus-5-6`, and the `effort` key is set to `low`. Watch the indentation when you copy this block. In this template `effort` is a child of `model`, on the same level as `id`, and does not sit at the top level next to `name` or `tools`.